Installers at a solar panel company can't follow the wrap-up messages from their quoting agent. After long runs with many tool calls, Claude Fable 5 sometimes mentions an option it weighed in thinking that they never saw, or dives into implementation detail. The developer considers banning shorthand everywhere.

A total ban isn't needed. In extended or agentic conversations, Claude Fable 5 can produce dense arrow-chain shorthand, deep implementation detail, references to unseen thinking, or overly technical phrasing. A communication-style addendum in the prompt mitigates this, and its opening lines separate two audiences:

```text
Terse shorthand is fine between tool calls. Your final summary is different: it's for a reader who didn't see any of that.
```

Brief notes while the agent works remain allowed. The closing summary is held to another standard, because the installer reading it followed none of the steps. The rest of the addendum asks for complete sentences, spelled-out terms and the outcome first.